Claude Approvals is turned on in observe mode, where its check shows what the policy would decide, through a dedicated GitHub pull request. From a branch in the repository, add `.claude/approvals.yml` in the root, in a pull request of its own. Merge when Claude comments that it "found the policy file in this change valid". An invalid file produces a failed check titled **This change breaks a policy file**, and the fix belongs in that same pull request.